**Q: Our ERP holds items for several plants. How does data-consolidate know which parts are ours, and what if we never told it?**

The data-consolidate skill in Claude for Manufacturing scopes every pull by the `### ERP scope` entry in the plant profile, which covers this plant's subsidiary, locations and parts. If nothing is set, Claude reports *scope not set* as a gap and asks, in so many words, "Which of these items are your plant's parts?" It also shows what a filter would catch, as in the skill's example *"10 of 515 items start `PN-`"*. Claude never picks a filter silently, and until the scope question is answered it will not reply to "how many parts" with a single figure.